A car rental company's upload script treats every conflict response as "this add-on name already exists" and gives up. Its developer has now seen conflicts that do not match that explanation.

Besides `plugin_name_taken`, the Plugins API for Claude Enterprise can return two other `409` responses from `POST /v1/organizations/plugins`.

`skill_name_taken` occurs when the plugin is going into the library marketplace, the default destination, and one of its skills carries the name of an organization skill. Rename the plugin's skill, or remove the organization skill in claude.ai.

A `409` without any `error_code` has two possible causes. Another upload with the same name to the same marketplace is in progress, or a plugin that this API does not list holds the name. Retry with backoff. If the `409` continues for more than a few minutes, change the manifest `name` and upload under that one.